At a recruiting-software company, the secret store hiccups right after a customer's tokens were renewed. The developer's instinct is to rerun the whole renewal function.

Under Linked billing, the Claude Platform OAuth beta feature with a credential per customer, the old refresh token has already been replaced, and resending it can end the link. Anthropic's Python refresh sample retries only the write, up to 5 attempts:

```python
for attempt in range(5):
    try:
        save_tokens(connection_id, tokens)
        return tokens.access_token, tokens.expires_at
    except OSError:  # your secret store's error type
        if attempt < 4:
            time.sleep(2**attempt)
error = hold_error(
    connection_id,
    "The refresh succeeded, but the new tokens could not be saved.",
)
error.new_tokens = tokens
raise error
```

The pauses last 1, 2, 4 and 8 seconds. `OSError` stands in for whatever your store raises, so swap in the real type. When all writes fail, the raised `RefreshOnHoldError` carries `new_tokens`, which you must still store without refreshing again.